Priya's deployment script dumps an entire JSON reply into a config file, and she wants it to extract only the secret. Two fields look like candidates, and she is unsure which to pick.

The reply comes from Reveal Tunnel Token in the Claude Admin API, `POST /v1/organizations/tunnels/{tunnel_id}/reveal_token`. It is a `BetaOrganizationTunnelToken` object with three fields:

```json
{
  "id": "ttkn_bb97000eaec162831399ca9b6684a4fdf5be49ace5683057b017aab5c87e19e0",
  "tunnel_token": "eyJhIjoiRVhBTVBMRSIsInQiOiJFWEFNUExFIiwicyI6IkVYQU1QTEUifQ==",
  "type": "tunnel_token"
}
```

She wants `tunnel_token`, the string holding the MCP tunnel's connection token. The `id` string identifies the current token value, and `type` names the object type, always `tunnel_token`. One trap is that `tunnel_token` appears both as a field name and as the value of `type`.

The endpoint is deprecated, superseded by `/v1/tunnels` on the Claude API, and will be removed after a migration window.